**Matching totals don't reveal sessions launched from a project**

Work in a new-projects-experience project can lead to an extra session: one of the project's sessions starts it for a user. Setting aside threads on a user's machine, the Claude Compliance API for Claude Enterprise doesn't surface such an extra session in either project-level view. Comparing the two views therefore won't expose it, because both omit it: the count in the project's `chats_count`, and the remote sessions that `GET /v1/compliance/apps/sessions/remote` returns under the `project_ids[]` filter.